**A session that starts differently after an update**

Oren, a data engineer, uses Claude Code interactively through a third-party provider and has never chosen a permission mode. After updating, he notices that his sessions begin in auto mode, and he wonders whether he changed something by accident.

He did not. Claude Code 2.1.283 changed the starting mode for two groups of interactive sessions: those on third-party providers and those with telemetry off. When no permission mode is configured, these sessions start in auto mode.

The change affects only the case where nothing is configured. The setting `permissions.defaultMode` still overrides it. If Oren prefers his sessions to begin in another permission mode, he sets `permissions.defaultMode` to that mode, and Claude Code uses his choice instead of auto mode.